A small plugin that Samuel keeps in `~/.claude/skills/` stopped working in his terminal the day he began using a teammate's launch script. He changed nothing in the folder.

His is a skills-directory plugin, one stored under `~/.claude/skills/` or `.claude/skills/`, and Claude Code ranks it below both session-only plugins and installed marketplace plugins with the same manifest name. Samuel runs `/plugin`, opens the **Errors** tab, and finds:

```
Not loaded — the name "<name>" is already taken by a session-only plugin (--plugin-dir / --plugin-url), which takes precedence
```

The script passes `--plugin-dir` with a same-named plugin. Had an installed marketplace plugin taken the name, the same `Not loaded` row would name that installed plugin.

To stop the session-only copy from shadowing his, Samuel sets its id to `false` in any settings file. For a manifest name of `hello-plugin`:

```json
"enabledPlugins": {"hello-plugin@inline": false}
```